**Linux machines connected to Claude Science on or before December 17, 2026**

A Linux machine linked to Claude Science with remote control on or before December 17, 2026 needs one extra step before its code can be allowed to change or save files in your folders. This applies whether you want access for all chats on the machine or for a single folder in one chat, and either kind lets code make irreversible edits. The step is to run the **Add compute** command on that machine a second time and answer yes to its questions.